The "restore original" button in a recipe-digitizing app fails on every click. The app sends scans of handwritten recipe cards to Claude, and its developer discarded the local copies, assuming the scans could be pulled back from Anthropic later. Each attempt ends in a 400 error.

The Claude Files API, which stores files under a `file_id` for reuse in Messages requests, does not hand uploads back. Only files created by skills or by the code execution tool can be downloaded, and their metadata shows `"downloadable": true`. A download request for a file that the app uploaded itself returns a 400 error.

The app therefore has to keep its own copy of each scan. Before offering a download link for any stored file, it can inspect the metadata with the Python SDK and look for that flag:

```python
file = client.files.retrieve_metadata(file_id)
print(file)
```